**Design note: a retry loop for generated SQL**

*Context.* SQL written by a language model can fail when it runs. The Claude Cookbook's Text to SQL guide (Python, published September 23, 2024) addresses this with query self-improvement: the generated SQL is executed, and on failure Claude analyzes the error and rewrites the query.

*Goals.* The loop is meant to catch syntax errors and other execution issues, to let Claude refine its output over successive tries, and to raise the likelihood of ending with a valid, executable query.

*Turning exceptions into feedback.* A wrapper around `run_sql`, the guide's function for executing SQL, converts both outcomes into a three-part return value:

```python
def execute_sql_with_feedback(sql):
    try:
        result = run_sql(sql)
        return True, result, "Query executed successfully."
    except Exception as e:
        return False, None, str(e)
```

Because the third value on failure is the error text, it can be inserted straight into the next prompt.

*Two kinds of prompt.* `generate_prompt_with_self_improvement(query, max_attempts=3)` starts with `generate_prompt_with_rag(query)`, which builds a prompt from the schema columns retrieved for the question. From the second attempt on, it sends this repair prompt, where `feedback` is the error and `sql` is the query that failed:

```python
prompt = f"""
The previous SQL query resulted in this error: {feedback}
Analyze the error and provide an improved SQL query.
Original query: {sql}
Explain your changes in <thought_process> tags and provide the corrected SQL in <sql> tags.
"""
```

*Stopping rules.* The first execution that succeeds ends the loop and returns `sql, result`. When every attempt fails, the function prints "Maximum attempts reached. Could not generate a valid SQL query." and returns `None, None`. The default of three counts the initial attempt, which leaves two repairs, and `max_attempts` is intended to be tuned to the use case and its performance requirements.